**Q:** I'm setting up a federation rule for our operator service account. Do I need some special OAuth-admin scope before it can look up or unlink customers in Claude Platform OAuth linked billing?

**A:** No special scope is involved. In the linked billing beta, checking a customer's link status and calling the unlink endpoint are both done as your app's operator service account, using an access token obtained through Workload Identity Federation. The federation rule that issues the token must have the `workspace:developer` scope. Since `workspace:developer` is the default, a rule left at its default scope already qualifies. If someone on your team chose a different scope for the rule, a token from it doesn't meet the requirement.